**Runbook: removing a departing user's credentials**

Use these steps when an end user closes their account and their Claude Managed Agents vault (beta, header `managed-agents-2026-04-01`) should stop granting access. A vault groups the third-party credentials of one user, and sessions reference it by ID.

1. **Choose archive or delete.** `POST /v1/vaults/{id}/archive` purges the secrets, cascades to every credential in the vault and keeps the records for auditing. Deletion is a hard delete and retains no record.

2. **Leave running sessions alone.** The platform re-resolves credentials periodically, during a session and across the vault's lifecycle, so an archival, a deletion or a rotation reaches a session in progress with no restart. After a vault is archived, running sessions continue and future sessions that reference it fail.

3. **Confirm through webhooks.** With a subscription to vault and credential events, the removal shows up as several notifications:

| Action | Vault event | Event for each credential |
| --- | --- | --- |
| Archive the vault | `vault.archived` | `vault_credential.archived` |
| Delete the vault | `vault.deleted` | `vault_credential.deleted` |

Archiving a vault that holds three credentials therefore produces one `vault.archived` event and three `vault_credential.archived` events.

4. **Read credential events with care.** The two credential events also fire when a single credential is archived or deleted directly. Receiving `vault_credential.deleted` does not prove that the whole vault is gone. Look for `vault.deleted` to establish that.

One more lifecycle event is available to subscribers: `vault_credential.refresh_failed`, which reports an `mcp_oauth` credential that could not be refreshed. These five events are not the complete webhook list, so a handler should not assume they are the only event types.